Eighteen tools make up one Claude marketplace plugin for launch research and launch management. Seven names begin with `get_`: `get_categories`, `get_launch`, `get_launch_context`, `get_leaderboard`, `get_my_account`, `get_product_profile` and `get_products`. Two begin with `find_` (`find_alternatives`, `find_investable_startups`) and two with `submit_` (`submit_feedback`, `submit_launch`). The remaining seven are `list_my_launches`, `open_launch_editor`, `prepare_launch_asset`, `search_launches`, `semantic_product_search`, `start_launch` and `update_launch`. Together they form the tool list of the Product Hunt plugin.